# Worked Example: From a Technical Finding to an Action Item

A marketer wants a technical review of a company website and uses the `/seo-audit` skill from Anthropic's marketing plugin. The plugin installs with these commands:

```bash
claude plugin marketplace add anthropics/knowledge-work-plugins
claude plugin install marketing@knowledge-work-plugins
```

The marketer gives the domain and chooses the "Technical SEO check" audit type.

**Examining the site.** The skill has Claude look for slow pages and their likely causes, which it lists as large images, render-blocking scripts, and excessive redirects. For mobile-friendliness, Claude reviews responsive design, tap targets, font sizes, and viewport configuration. It searches for internal and external 404s (links to missing pages) and redirect chains, checks for a secure HTTPS connection and mixed content issues, and flags duplicate content risks along with pages that should be indexed but may not be. Core Web Vitals signals, meaning LCP, FID/INP, and CLS indicators, are judged from observable page behavior.

**Recording results.** Findings go into a table where the status is Pass, Fail, or Warning. The rows below are hypothetical:

| Check | Status | Details |
|---|---|---|
| Page speed | Warning | Large images on the homepage |
| HTTPS | Pass | No mixed content found |
| Broken links | Fail | Internal 404s on blog posts |

**Writing the action item.** Fixing broken links is one of the skill's own examples of a Quick Win. The entry must say specifically what to do, rate expected impact as high, medium, or low, estimate effort, and list dependencies if there are any.